A `document` block cannot be placed directly in an `assistant` message when calling the Messages API under Claude API version `2026-10-21`. A request built that way returns a 400 error. The restriction is one of the Messages API changes introduced by that version, which a request selects with the header `anthropic-version: 2026-10-21`.